Where a tool executes determines where a Swift developer registers it in the beta Claude for Foundation Models package. Web search, web fetch and code execution happen on Anthropic's infrastructure in one round trip, leaving the framework nothing to call on the device. These server tools are listed on the model, as in `ClaudeLanguageModel(name: .sonnet5, auth: auth, serverTools: [.codeExecution])`. Your own logic, such as a restaurant lookup, is run on the device by Apple's Foundation Models framework when Claude calls it. Such a client-side tool conforms to `Tool` and goes on the session:

```swift
let session = LanguageModelSession(model: model, tools: [FindRestaurantsTool()])
```